A developer at an insurance firm runs Claude Code on Amazon Bedrock from the office network. His request fails with a 401, and he assumes his token has lapsed. Yet the message begins with `AWS authentication failed`, not `AWS credentials expired or invalid`, and signing in again changes nothing.

Claude Code labels it this way on purpose. Amazon Bedrock doesn't report an expired token as a 401; it reports one as a 403. A 401 from that endpoint typically comes from something else in the request path, such as a corporate proxy. A credential refresh fixes only an expired token, so the proxy is worth raising with the network team.

The `AWS credentials expired or invalid` message belongs to a 401 from Claude Platform on AWS or the Mantle endpoint, the providers that do report an expired security token that way.